The IP Author plugin for Claude, which covers patent search and analysis, lists these nine search and analysis tools among its 19 tools in the Claude marketplace:

```
search
prior_art_search
freedom_to_operate
landscape
landscape_status
evidence_of_use
sep_analysis
examiner_compare
filewrapper_search
```

Its listing warns that results are research support, not legal opinions, and should be reviewed by qualified counsel.